An architecture firm's training dashboard still lists an employee who left in the spring, and it shows another under an old email address. The dashboard syncs Claude Academy enrollments (each one member's record in one course) from the Admin API, and after its first run it has always used the `updated_at_gte` filter to read only changes.

That filter has gaps. It doesn't report an enrollment that leaves the list, which happens when a member leaves the organization or deletes their Claude Academy data. It also might not return an enrollment when its member rejoins the organization, when an email address changes, or when a course title changes.

To see the current list, the developer can call the Python SDK without the filter and compare by `id`:

```python
client = anthropic.Anthropic()

enrollments = client.organization.academy.enrollments.list(
    order_by="updated_at", order="asc", limit=1000
)
```

The endpoint serves Claude Enterprise organizations without HIPAA readiness enabled.